"No way on" is the ending that the Claude Security plugin's continue-scan recipe uses when a stopped scan in Claude Code cannot be resumed. Claude tells the user, in its own words, why the scan cannot continue. If the run directory `runDir` holds `votes.json`, earlier runs are recorded, so Claude follows the scan recipe's Delivery for that directory and relays the render's line on the candidates that were left. Without `votes.json`, Claude names the report directory and says that it holds no report.